**Q: To save time, I was going to test Claude models on some sample documents I found instead of digging out our actual reports. Any problem with that?**

Yes. Sample data only shows how a model does on samples. Claude Academy's Introduction to Evals course says that the cases in an eval, each one an input paired with its expected answer, should be task-specific and built from your own real inputs. If your prompt will process your monthly project reports, build the cases from those reports.

The selection matters as much as the origin. Above all, the mix of cases should look like what production sends you, including the unusual inputs, such as scanned reports, at roughly the share in which they arrive.